Writing his first automated check for Claude Code, a backend developer named Olu gets stuck on wording. Should he phrase it as a prohibition, or describe the state he wants to be true? He drafts it both ways and cannot tell which one is allowed.

Both are. In a Claude Code prompt hook (`type: "prompt"`, which asks an LLM for a decision) or an agent hook (`type: "agent"`, which spawns a subagent with tool access), the `prompt` can be a rule about what to block or allow, or a condition that must hold:

```json
{ "type": "prompt", "prompt": "Block any Bash command that reads `.env` files" }
```

```json
{ "type": "agent", "prompt": "All unit tests pass" }
```

The first handler is a rule and the second is a condition, and either style works with either hook type. Agent hooks are experimental and may change, so command hooks are preferred for production workflows.